A carpenter named Idris has been tested more than once over the past few years. He wants to review what the doctor wrote, look at his scan findings, and see whether his measurements have moved since the earlier visits. He wonders if one connection to Claude reaches all of that or only part of it.

His tests were done through Elfcare, so the Elfcare plugin for Claude is the relevant tool. It covers a user's published health results, and its Claude marketplace listing names what these include: the doctor summary, biomarkers, imaging results, body composition data, and trends over time.

After Idris connects his Elfcare account, he can ask Claude about the doctor summary for the written notes, the imaging results for the scans, and trends over time for changes between visits. The plugin works with published results, and access is read-only and requires his consent.